**Running analytical SQL on files, URLs, S3 and remote databases**

A user may want to query a local parquet, csv or json file with SQL, or point a query at a URL, an S3 path or a remote database such as Postgres, MySQL, MongoDB, ClickHouse Cloud, Iceberg or Delta Lake. The ClickHouse Best Practices plugin for Claude has a skill for these requests, with particular emphasis on analytical SQL. The skill's name is `chdb-sql`.